**Is ECDSA allowed on the server cert, or just on the CA?**

*I noticed the generated tunnel CA is elliptic curve while the generated server cert is RSA. Different crypto rules for each?*

The rules are identical for both. For MCP tunnels on Claude Platform, currently in research preview, a CA certificate and a server certificate from your own PKI share one minimum: RSA 2048-bit or larger, or ECDSA P-256 or larger, with a SHA-256 or stronger signature. An ECDSA P-256 server certificate therefore meets the strength rule, and so does an RSA 2048-bit CA. The split you noticed reflects what the setup component generates, not a separate requirement. Dates count too: the server certificate, like the CA, must be within its validity period.